Dropping a tool from a Messages API request has a consequence for slow calls to it. Say Claude called `run_tests`, and the next request leaves that tool's definition out. The call can't be async then, which means it can't get a `"running"` result now and the outcome later. The rule behind this belongs to async tools: a call is eligible only when its tool is a custom tool and the request defines it.